**Decision guide: which AI Fluency course in Claude for K-12 fits you?**

Claude Academy's Claude for K-12 collection contains two courses with similar names. Both rest on the 4D Framework, so the choice depends on whose AI fluency you are trying to develop.

*You want to build your own skills.* Take "AI Fluency for pK–12 educators." This course is meant for an educator developing practical AI fluency personally, with attention to supporting student learning while staying true to their mission and values. Expect about 3 hours of work spread over 10 lessons and 1 quiz. It is the first entry under "Start here."

*You want to train the people you work with.* Take "AI Fluency for pK-12 Train the Trainer." It prepares pK–12 educators to lead AI fluency training for their colleagues and supplies a ready-to-run workshop kit grounded in the 4D Framework. With 4 lessons, it runs about 45 minutes.

| | AI Fluency for pK–12 educators | AI Fluency for pK-12 Train the Trainer |
|---|---|---|
| Purpose | Build your own AI fluency | Lead training for colleagues |
| Contents | 10 lessons, 1 quiz | 4 lessons |
| Time | About 3 hours | About 45 minutes |
| Basis | 4D Framework | 4D Framework |